Mode 3 of the renewal-tracker skill, from the commercial-legal plugin in Anthropic's claude-for-legal repository, scans a contract lifecycle management (CLM) system for active agreements that have renewal dates and bulk-loads them into the renewal register. The skill's instructions tell Claude to offer this mode when two conditions hold: the register is empty and the CLM is connected.